A second `requires_action` idle event keeps a thread's scripts open in this case of Claude Managed Agents (beta) with async tools: the thread was at `requires_action`, a call still waits on you, and an `exhausted` error from outside a model request (a `session.error` whose `retry_status` type is `exhausted`) came as the server started to run the thread again. The message or answer that you sent isn't read yet. It stays unread until the thread gets its next input.